**Worked example: drawing a process diagram in Claude Slides by keyboard**

Priya is editing a Claude Slides deck on a Mac and wants a small flow diagram. Her focus is on the slide, which matters because the single-letter shortcuts work only when she isn't typing and focus is neither on the formatting toolbar nor in the properties panel.

She presses R, and a rectangle appears, already selected. The arrow keys move it, and Shift with an arrow takes smaller steps. Cmd+D duplicates it for a second step. D adds a diamond and Shift+L a connector; Shift+R, O, and L would give a rounded rectangle, an oval, and a line. An accidental O leaves an oval, which Cmd+Z removes.

T creates a text box that opens for typing. She types "Review" and presses Escape, which keeps the text, as Tab also would. Had she wanted to undo the new box, Escape would still have come before Cmd+Z. Cmd+B makes the label bold, and ] brings it to the front ([ sends an object to the back). Pressing Return on the box later reopens it with the cursor at the end.

With the free-standing diamond selected, F6 takes her to its formatting toolbar. She moves between buttons with the Left and Right arrows, uses one with Space, and returns to the diamond with Escape.

One heading ignores the arrows because it's part of the slide's layout, so she asks Claude to move it. Finally, Cmd+0 fits the slide to the window. On Windows, Ctrl replaces Cmd in these shortcuts and Enter replaces Return.